**Worked example: predicting span attributes from two Messages requests**

An application sends two requests to the Claude Messages API, and each produces OpenTelemetry spans named `anthropic.messages.create`. Request A sets `max_tokens` to 4096, sets `effort` in `output_config`, sets the output format to JSON, and names two betas in its `anthropic-beta` header. It has no `thinking` object. Request B sets `max_tokens` to 8192 and has a `thinking` object with a `type` and `budget_tokens`, but no `effort` and no output format.

| Attribute | Request A | Request B |
| --- | --- | --- |
| `gen_ai.request.max_tokens` | 4096 | 8192 |
| `gen_ai.request.reasoning.level` | the `effort` value | absent |
| `gen_ai.output.type` | `json` | absent |
| `anthropic.thinking.type` | absent | the `thinking.type` value |
| `anthropic.thinking.budget_tokens` | absent | the `budget_tokens` value |

The span for request A also has `anthropic.beta`, a string array holding the two beta names. The effort, thinking type and budget attributes follow a single rule: when the request doesn't set the value, the span leaves the attribute off.

Now suppose the span for request B reports 1,200 in `gen_ai.usage.output_tokens` and 900 in `gen_ai.usage.reasoning.output_tokens`. Thinking tokens are part of the output tokens, so the output total stays 1,200, with 900 spent on thinking and 300 on other output. Adding the two figures to get 2,100 counts the thinking twice.

That split isn't always available. `gen_ai.usage.reasoning.output_tokens` is absent when thinking tokens aren't counted apart from other output tokens, for example on a model whose responses lack details for the output tokens.